The Code of Conduct in the anthropics/anthropic-sdk-rust GitHub repository, which holds the Anthropic SDK for Rust, is an adaptation of another document. Its closing part, headed "Attribution," reads: "This Code of Conduct is adapted from the Contributor Covenant, version 2.1." The text is kept in the repository file `CODE_OF_CONDUCT.md`.